**Question:** I'm writing the branch that throws away old messages after Claude compacts a chat. What exact condition makes that deletion safe?

**Answer:** Two things must be true: the response contains a `compaction` block, and the block's `content`, the summary, is not `None`. This applies to threshold compaction (beta header `compact-2026-01-12`) when you pause and keep recent turns. In Python:

```python
compaction_block = next(
    (block for block in response.content if block.type == "compaction"), None
)

has_summary = compaction_block is not None and compaction_block.content is not None
```

Rebuild your history only when `has_summary` is true. `stop_reason` is the wrong signal, because it reads `"refusal"` rather than `"compaction"` if the summary was blocked. With async tools, also keep the original messages if a tool call was still running at the block, or if a kept message answers an earlier call.